Synthesizing insights across multiple meetings and turning them into actionable recommendations became possible for one meeting platform when it incorporated Claude, according to its chief executive. He credited the change with "driving tangible business outcomes for our customers" and summed it up this way: "With Claude, our platform evolved from a meeting recap tool to a powerful intelligence engine." The speaker was Raphael Allstadt, who co-founded tl;dv and serves as its CEO.